Scheduling work in Claude Code takes a different command depending on how you authenticate. Cloud scheduled tasks, reached with `/schedule`, are limited to people signed in with a claude.ai subscription account. A developer running Claude Code through Microsoft Foundry, Amazon Bedrock, Claude Platform on AWS, or either Google Cloud offering (Google managed or Anthropic managed) has no `/schedule` and should turn to `/loop` for scheduling.